In-Client OAuth is the authorization flow for subsequent opens of a Zoom App, meaning the times a user opens it in the Zoom client after the initial install. The partner-built Zoom plugin in Anthropic's knowledge-work-plugins repository gives the order of frontend calls:

```javascript
zoomSdk.config({...})
zoomSdk.authorize({ codeChallenge, state })
```

The user approves in a Zoom popup, with no browser redirect. The `onAuthorized` event then fires with an authorization code, which the frontend sends to the backend. The backend exchanges the code plus the `code_verifier` for tokens.